**Running a Claude Code hook for one kind of session start or end**

A hook that should run only for a particular way of starting a Claude Code session, whether `startup`, `resume`, `clear`, `compact` or `fork`, names that value in a `SessionStart` matcher. One that depends on the reason a session closed, such as `logout`, `prompt_input_exit`, `clear`, `resume` or `other`, belongs on `SessionEnd`. The values `init` and `maintenance` identify the CLI flag that triggered setup, and the event that filters on them is `Setup`.